**Handling unknown reasons for a failed account migration**

Code that reads why a personal Claude account failed to migrate into an organization should expect reason strings it has not seen, because the Claude Compliance API may add values over time. The right handling for an unfamiliar string is a generic failure. When interpreting known strings, read "target" as the organization and "source" as the member's personal account. No reason repeats within a record, and `"unspecified"` never shows up in practice. These strings arrive in the optional `failure_reasons` array of `account_migration_failed` activities from `GET /v1/compliance/activities`.